**Which plans can sit beside a Console account**

No plan tier rules out having API access under the same email. A person on the free plan can hold a Claude Console account for the Claude API with the address they already use, and so can someone on Pro, Max, Team, or Enterprise. These five plan names describe what Anthropic calls a Claude account, a separate thing from the Console account and one that functions independently of it.